An engineering lead named Tomasz has one free afternoon to offer his team for learning, and he would like each person to finish with something that shows they completed the training. He needs to know how long a course runs and what it awards before he blocks the calendar.

The Claude Academy course AI Fluency for Builders fits that slot. It has 9 lessons, runs about 3 hours and includes 1 quiz. It teaches product people, engineers and makers to collaborate with AI from the framing of a problem to a shipped product. Learners earn a completion badge by completing the final course quiz, which sits in the closing module, Wrapping up. Tomasz should therefore leave time for the quiz at the end, and tell the team to have an AI tool ready, since one is recommended for hands-on practice.